**Reopening a hidden folder**

Marta analyzes survey data in Claude Desktop Code sessions and keeps lookup tables in a home folder outside her project. Since Claude can't read them, she copies the tables into every new project by hand.

Her organization sets `blockReadsOutsideWorkingDirectories`, which limits reads outside the session's folder and any allowed roots. The block guards against content that steers Claude into her files, and it doesn't guard against Marta herself. In her own Claude Code settings she can re-open any path, up to her whole home folder, with either of two settings:

* `sandbox.filesystem.allowRead` applies to shell commands.
* `permissions.additionalDirectories` applies to file tools and shell commands.

Committing the setting to the project would not work, because a settings file tracked in a git repository can't re-open a path. Administrators should also know that two Claude Code policy keys can weaken the block.